`verifyZoomWebhookSignature(req)` is the Node.js function in the Zoom plugin's Team Chat webhook guide that checks a webhook's signature. It reads the secret token from the environment variable `ZOOM_VERIFICATION_TOKEN`. A missing header makes it throw 'Missing signature headers', and a mismatch makes it throw 'Invalid webhook signature'.

```javascript
const crypto = require('crypto');

function verifyZoomWebhookSignature(req) {
  const signature = req.headers['x-zm-signature'];
  const timestamp = req.headers['x-zm-request-timestamp'];
  const secretToken = process.env.ZOOM_VERIFICATION_TOKEN;

  if (!signature || !timestamp) {
    throw new Error('Missing signature headers');
  }

  const message = `v0:${timestamp}:${JSON.stringify(req.body)}`;

  const expectedSignature = crypto
    .createHmac('sha256', secretToken)
    .update(message)
    .digest('hex');

  if (signature !== `v0=${expectedSignature}`) {
    throw new Error('Invalid webhook signature');
  }

  return true;
}
```